A team running an internal LLM gateway for a logistics company keeps Claude throughput ceilings in a YAML file, and the numbers drift whenever Anthropic adjusts them. The Rate Limits API, part of the Admin API on Claude Platform, lets the gateway read its current organization limits at startup. With an Admin API key in `ANTHROPIC_API_KEY`, the Python SDK call is:

```python
client = anthropic.Anthropic()

for entry in client.organization.rate_limits.list():
    models = f" ({', '.join(entry.models)})" if entry.models else ""
    print(f"{entry.group.type}{models}")
    for limit in entry.limits:
        print(f"  {limit.type}: {limit.value}")
```

Iterating fetches further pages automatically, so the gateway needs no paging loop. Each entry describes one rate limit group: `entry.group.type` names its kind, `entry.models` holds its models, and each item in `entry.limits` has `type` and `value`. The `if entry.models` check matters because groups that aren't model groups have no model list.